Workspace admins and owners who want to see how much of their team's work Claude Code assisted need no external tools or data pipelines to get the figures. The numbers show up in the Claude Code analytics dashboard those roles can already access. Anthropic added them there as contribution metrics, introduced in public beta on January 29, 2026.